Changing a member's existing spend limit override in a Claude Enterprise organization takes the same call as creating it. Limits are keyed on the pair `(scope, period)`, meaning who the limit applies to and the recurring window it covers, so setting a limit again for that user and period replaces the existing one in place. This upsert behavior belongs to `POST /v1/organizations/spend_limits` in the Spend Limits API. Only Claude Enterprise organizations have the API, and the Enterprise Admin API key making the call needs `write:spend_limits`.